Turning the built-in tools on by default and choosing their permission policy can both be done in a single object when creating a Claude Managed Agents agent (beta `managed-agents-2026-04-01`). Write `"enabled": true` for the first and `"permission_policy": { "type": "auto" }` for the second. Both keys go in the `default_config` of the built-in toolset entry, whose type is `agent_toolset_20260401`:

```json
{
  "type": "agent_toolset_20260401",
  "default_config": {
    "enabled": true,
    "permission_policy": { "type": "auto" }
  }
}
```